Debugging a path-specific rule or a lazily loaded `CLAUDE.md` in a subdirectory is easier with a log of what Claude Code actually loaded. A useful log shows which `CLAUDE.md` and rules files came in, the moment each one loaded, and the reason. You can produce it with a hook, meaning a shell command attached to a fixed lifecycle event; the one for this job is `InstructionsLoaded`.